The session lifecycle in Claude Managed Agents is written as `rescheduling -> running <-> idle -> terminated`, and those four words are the possible session statuses. The two-way link between `running` and `idle` is the normal working rhythm. A new event moves the agent from `idle` to `running`, the status in which it is actively doing work, and finishing that work returns it to `idle`. `rescheduling` follows a retryable error, and `terminated` is the irreversible end state.